**Half our team uses Claude Desktop on our provider as well as Claude Code in the terminal. What managed settings are safe on those machines?**

Deploy `forceLoginOrgUUID` with `"parentSettingsBehavior": "merge"` beside it, and omit `enforceAnthropicSignIn` and `requiredMinimumVersion`, which can stop Claude Desktop's sessions.

```json
{
  "forceLoginOrgUUID": "xxxxxxxx-xxxx-xxxx-xxxx-xxxxxxxxxxxx",
  "parentSettingsBehavior": "merge"
}
```

A computer with this file refuses organizations other than yours, but it doesn't require developers to sign in to your Enterprise Admin Console organization. Don't drop the second key. Without `parentSettingsBehavior`, Claude Code ignores the settings that Claude Desktop passes to its sessions, and those include the sandbox for Code sessions.